The other side's counsel has asked for some give, and the sole lawyer at a craft brewery is deciding what she can hand over in an equipment lease without hurting the company.

Tier 3 of the Negotiation Priority Framework answers her question. The framework is part of the `/review-contract` skill in the Legal plugin of Anthropic's knowledge-work-plugins repository, and it ranks proposed contract changes in three tiers. Tier 3, Nice-to-Haves (Concession Candidates), covers issues that improve the organization's position but can be conceded strategically:

- Preferred governing law, if the alternative is acceptable.
- Notice period preferences.
- Minor definitional improvements.
- Insurance certificate requirements.

The condition on governing law matters: it counts as a concession candidate only when the alternative jurisdiction is acceptable. The skill's strategy trades Tier 3 concessions to secure wins on Tier 2 Should-Haves. The plugin gives no legal advice, and its analysis needs review by qualified legal professionals.